When a code execution response on the Claude API holds several calls and several results, an identical ID string tells you which belong together:

```json
{"type": "server_tool_use", "id": "srvtoolu_01B3C4D5E6F7G8H9I0J1K2L3",
 "name": "bash_code_execution", "input": {"command": "ls -la | head -5"}}
```

The block that answers this call carries `"tool_use_id": "srvtoolu_01B3C4D5E6F7G8H9I0J1K2L3"`. Because the operation was a shell command, that block's type is `bash_code_execution_tool_result`. Had Claude viewed, created, or edited a file, the answering block would instead be the tool's other result kind, `text_editor_code_execution_tool_result`.